Keeping deployment risk to a minimum is the benefit of improving code in increments, whether that means tuning database queries, adding caching or reworking algorithms. In exchange, several engineers have to coordinate and the changes need extensive testing. Anthropic lays out this tradeoff for incremental refactoring in its claude.com article "Optimize code performance quickly," which is dated October 6, 2025.